**Settings changed, behavior unchanged**

If a configuration edit seems to do nothing in anthropics/agent-sdk-workshop, the agent is still working from the values it loaded when it launched. This Python workshop for the Claude Agent SDK requires a restart between changes: exit with Ctrl-C, then re-run `./workshop demo`. The restart is necessary because there is no hot reloading of `config.py`.